**Q: Why did QuickDesign start its MCP server with lookup-style tools? And do those cost anything?**

The quickdesign skill's MCP reference explains that Phase 1, the first stage of the rollout, ships read-mostly tools so that the OAuth and transport plumbing is "battle-tested" before paid generation is added. On price, the skill's MCP tool table has 10 tools and lists every one of them at a cost of 0. They cover Spy Brands (the competitor ad library), model and cost lookups, the user's saved designs and a brand scrape. The table appears under a Phase 1 heading, although nine of its 10 entries are marked "(Phase 2)". Anything that uses credits is currently CLI-only.